# How math-olympiad scales to the model running it

The math-olympiad skill is a Claude Code plugin in the anthropics/claude-plugins-official repository. It solves competition math problems and subjects each proof to adversarial verification. One of its reference files, `model_tier_defaults.md`, adjusts the skill's parameters to model capability across three tiers, Haiku, Sonnet and Opus, which it names by family rather than by version.

Budget, the file states, is not the constraint. Two other things are. The first is diminishing returns: past a certain point, additional voters (verifiers that each judge a proof) stop helping. The second is what the file calls the asymmetric noise floor. It holds that Haiku verifiers are individually less reliable, and it concludes that the right response is width, not depth.

Each tier gets a short characterization. For Haiku it reads "Width compensates for per-sample noise. Scaffolding is where the leverage is." Sonnet is described in one word, "Balanced." Opus is labeled "Depth": the file regards each Opus sample as strong, so effort goes into making the adversarial pass harder.

The number of parallel solvers, meaning attempts at the problem run side by side, shows this scaling directly. Haiku runs 12, Sonnet runs 6 and Opus runs 4. The file calls Haiku's setting a wide fan and explains that each individual solve is weaker, so the skill casts a wider net.

The smallest tier does not receive a stripped-down version of the skill. The stated rationale is that "The skill's value is highest where the base model is weakest," and the instruction that follows is to give Haiku the full harness.